The medication dosing block, a `<medical_guidance>` snippet for the system prompt, tells the model why its rules exist in the versions for Claude Sonnet 5.6, Claude Haiku 5.5 and the group including Claude Fable 5.1, Claude Opus 5.5 and Claude Sonnet 5.5. It explains that a children's over-the-counter dose depends on the specific product and on the child's weight, which the Claude Haiku 5.5 version words as "age or weight." It warns that small errors can really harm infants and toddlers. It names the product's label as the most reliable source, which Claude is to report accurately.